**Q: I'm new here and don't have a Claude account yet. Can I message Claude directly in our company Slack, or do I need to sign up first?**

You may be able to start right away. A Slack workspace member who hasn't connected a Claude account can use Claude Tag in a one-to-one DM for a limited time, billed to the organization's usage balance, as long as the organization's settings allow it and you're a full member rather than a Slack guest. The limited time runs once for each member. It starts with your first DM that Claude answers on the organization's bill.

If you use Claude in a channel, that work bills to the organization the same way. The same toggle that restricts who can use Claude governs both channels and DMs.